Sometimes the turn has already finished by the time a C# client reconnects to its Claude Managed Agents session (beta). The new stream would then deliver no event that ends the read loop, so the client must recognize the situation from the status and the history, and stop. One sign is a session status of `terminated`. The other has two parts that must both hold: the most recent status event is an idle whose reason is something other than `requires_action`, and the history shows neither a `user.message` nor a `user.define_outcome` event after that idle.